Sketching a tree view for an internal console, a developer at a furniture group puts the parent company at the top, with the Slack workspaces for design, factories and showrooms beneath it. She goes looking for an endpoint that returns the top node and finds none.

The company-level grouping is a Slack Enterprise Grid, which holds several workspaces under one company. The Claude Tag API, in beta for Claude Enterprise organizations only, doesn't treat the Grid as a resource and gives it no ID. The IDs that the API issues belong to workspaces (`slws_`) and channels (`slch_`) that are set up, meaning that Claude Tag holds a settings record for them.

Her console should create the top node itself. The Grid does have a Slack org ID that starts with `E`, but that identifier comes from Slack and isn't a Claude Tag API ID.